Two engineers at a veterinary-clinic scheduling company, one writing PHP and one writing Go, can't find each other's tool setting when they compare code for starting agent sessions. Searching the Go service for the PHP spelling returns nothing.

Both are looking at async tools in Claude Managed Agents, an option that is set when a session is created. The field has a different spelling by language:

| Where | Field name |
| --- | --- |
| API request body | `async_tools` |
| Java SDK, PHP SDK | `asyncTools` |
| C# SDK, Go SDK | `AsyncTools` |

The PHP engineer writes `asyncTools` and the Go engineer writes `AsyncTools`, and both mean the same session field. Claude Managed Agents is in beta, and it uses the beta header `managed-agents-2026-04-01` whichever language sends the request.